**Getting long-running agents into production**

To take a long-running autonomous agent into production, a team can draw on four pieces that Anthropic provides together: a harness that calls Claude, sandboxes in which the agent's code executes, handling for credentials, and a history of each session. Anthropic offers these through a suite of composable APIs for building and deploying agents, named Claude Managed Agents.